To find the files of an attached memory store inside a self-hosted sandbox for Claude Managed Agents (beta), look under `/mnt/memory/`. One directory exists there per store, holding a local copy, so the layout is `/mnt/memory/<store>/`, as in `/mnt/memory/user-preferences/`. Code that needs the exact location can read it from the API: the session's memory store resource reports it in `mount_path`. The same field is named `mountPath` in the Java and PHP SDKs and `MountPath` in the C# and Go SDKs.